The required context for drafting a clinical trial protocol with Claude includes three sets of attached files: the company's internal documents on the drug, prior clinical data, and all preclinical data, including toxicology. Personal health information should be left out of these attachments. Claude drafts from the files, since most of a protocol comes from a company's documents and prior clinical data on the drug.